**Q: I'm new to the Zoom API. To see whether a user is active yet, I think I just GET the user by ID with my token as a Bearer header. Is that right?**

A: Yes, that is how the Zoom plugin for Claude, in Anthropic's knowledge-work-plugins repository, does it in its "User and Meeting Creation Chain" example. It sends `GET https://api.zoom.us/v2/users/{userId}` with an `Authorization: Bearer <accessToken>` header, and the response holds the user's details, including `status`:

```javascript
async function getUser(userId, accessToken) {
  const response = await axios.get(
    `https://api.zoom.us/v2/users/${userId}`,
    {
      headers: { 'Authorization': `Bearer ${accessToken}` }
    }
  );
  return response.data;
}
```

The example's polling loop calls this `getUser` helper and checks whether `status` equals `active`.